**Denied Managed Agents calls that run anyway on an older SDK**

A custom tool call that Claude Managed Agents denied can still execute if an older SDK is serving the tool, since such a release can run every call. Upgrading to the latest SDK brings two things: calls marked `ask` wait for your code's `user.tool_confirmation`, and the new permission fields have types. Do the upgrade first, and only then switch `permission_policy` to `auto` or `always_ask`. This applies to tools served by the SDKs' session tool runner or by their environment worker.